**Ports `6275` and `6278` in the MCP Inspector**

Two default ports of the MCP Inspector web backend serve MCP Apps. Port `6275` belongs to the MCP Apps sandbox and is changed with `MCP_SANDBOX_PORT`. Port `6278` belongs to the app-origin server for apps that declare `_meta.ui.domain` and is changed with `MCP_APP_ORIGIN_PORT`. Giving either variable the value `0` lets the operating system choose the port. If the sandbox variable is missing or invalid, the backend falls back to `SERVER_PORT`, the old v1 proxy port setting, which has no other role now.